Reading a memory (a text document at a path in a memory store) through the Anthropic Terraform provider always means saying which store contains it. Store IDs begin with `memstore_`, and the `anthropic_beta_bedrock_memory` data source takes that ID as a String in `memory_store_id`. No other argument is marked as required. The data source's schema puts `betas`, `find_one_by`, `memory_id` and `view` in the optional group.

```hcl
data "anthropic_beta_bedrock_memory" "notes" {
  memory_store_id = "memstore_..."
  memory_id       = "mem_..."
  view            = "basic"
}
```